**Which compliance standards can the Opsera DevSecOps plugin audit against, and what do I get back?**

The Opsera DevSecOps plugin, listed in the Claude plugin marketplace, supports four frameworks: SOC2, HIPAA, PCI-DSS and ISO 27001. The command for this tool is:

```
/compliance-audit
```

Running it assesses how well a codebase aligns with those standards. The plugin's listing calls the auditing evidence-based and says that it maps your codebase against regulatory frameworks and produces remediation roadmaps. Like the plugin's other core tools, compliance auditing is described as returning detailed findings with severity ratings and actionable remediation steps.